If the Claude API rejects a request right after a turn of browser actions, check whether one of those calls went unanswered: a missing answer has that effect. Suppose Claude issued three browser calls. Your code runs them first to last, then puts three `tool_result` blocks in the following `user` message, every one including this field:

```json
"toolset_name": "browser"
```

This is the result protocol for manually handling the browser use tool, `browser_toolset_20260801`.